One project refused to go away during a veterinary clinic network's spring cleanup of claude.ai. The response was 409 Conflict, and the developer wondered whether half of the project's contents had already been removed. Its owner mentioned a thread linked to her office desktop.

Nothing was removed. In Claude Enterprise organizations, the Compliance API's Delete project endpoint returns 409 Conflict and deletes nothing when a project in the new projects experience has a session that blocks the delete. The session of a thread connected to the owner's computer is one example.

This differs from a 429 or a 503 with no error code, which can follow a partial delete. The repeat rules cover timeouts, 5xx and 429, so the script should set a 409 aside for a person to review. A classic project returns 409 for another reason: chats are still attached to it.